`cowork_mcp_always_allow_enabled` reports whether members can choose "Always allow" for connector tools that can make changes. It applies to Cowork, cloud sessions, and unified Chat and Cowork, and its admin setting is "Allow 'Always allow' for connector tools". The Compliance API returns it as a Boolean from `GET /v1/compliance/organizations/{organization_id}/settings`. A false value leaves an exception: scheduled tasks can still run these tools without approval.